**Worked example: placing four rows in the Quality Register**

Suppose a site called Fairview uses the Claude for Manufacturing plugin, and its Quality Register, the dashboard of nonconformances (NCRs) run through the plugin, holds four rows. The plugin's live-dashboard rules settle how each one appears.

**Row A has a customer-escape clock running.** It goes to the top of the open items table, because escape clocks are listed before everything else. With several such rows, the soonest deadline would come first. Its status pill uses `--critical`.

**Row B is awaiting approval, and nobody has been assigned to it.** Having no escape clock, it falls among the remaining rows, which are ordered by age. The pill is `--warn`, the color that also marks a blocked row, and the owner column says *unassigned* because a blank is not allowed there.

**Row C is open and has no due date.** Overdue means a due date before today on a row that is not closed, so this row cannot qualify. It is not treated as on time either. It is labelled *no due date*.

**Row D, NCR-2026-0141, was due yesterday and is still open.** That makes it overdue. The user then says "close NCR-2026-0141", which for now is the way to close a row, since the page cannot be edited directly. The skill sets the status to `closed`, notes who said so and when, and republishes. Row D stops being overdue and takes the `--good` color. The plant's quality system is unaffected, and the skill says that whoever owns the NCR closes it.

Each open row fills the same columns: NCR, part, lot, status, 8D step, owner, due, escape clock and age in days, with the NCR, part and lot numbers in mono.